The side menu in Claude for iOS may show a person's pins and sections, in the same order, on iPhone and iPad when they have the new look (Claude's beta web and desktop layout for Free, Pro, Max and Ultra plans). It requires iOS 26 or later and the latest version of the app, and it is rolling out gradually. Pinned connector apps don't appear in it. After unpinning an older project there, you may need to unpin it on the web too.